**Q: I have a PEM private key for my service. In the MCP Python SDK, do I just pass it to the provider the way you'd pass a secret?**

It takes two steps. First describe the signed JWT with `SignedJWTParameters`, then give its assertion provider to `PrivateKeyJWTOAuthProvider`. Both classes live in `mcp.client.auth.extensions.client_credentials`:

```python
from pathlib import Path

from mcp.client.auth.extensions.client_credentials import (
    PrivateKeyJWTOAuthProvider,
    SignedJWTParameters,
)

jwt_params = SignedJWTParameters(
    issuer="my-service",
    subject="my-service",
    signing_key=Path("private_key.pem").read_text(),
    signing_algorithm="RS256",
    lifetime_seconds=300,
)

provider = PrivateKeyJWTOAuthProvider(
    server_url="https://mcp.example.com/mcp",
    storage=InMemoryTokenStorage(),
    client_id="my-service",
    assertion_provider=jwt_params.create_assertion_provider(),
    scope="read write",
    issuer="https://auth.example.com",
)
```

Mind the two `issuer` arguments: in `SignedJWTParameters` it is your client ID, while on the provider it pins the authorization server that provisioned the credentials. `InMemoryTokenStorage` is your own class with async `get_tokens`, `set_tokens`, `get_client_info` and `set_client_info` methods.